To see every plugin marketplace in a Claude Enterprise organization, whether the organization owns it or a member keeps it as a personal one, send a bodiless GET request to `https://api.anthropic.com/v1/organizations/plugin_marketplaces`. A plain call can leave the query string empty and carry only headers. This is the Claude API's List Plugin Marketplaces endpoint, one of the Plugins API operations. It only reads: marketplaces are created, connected to a repository and deleted in claude.ai. Organizations on Claude Platform (Claude Console), and those that have HIPAA readiness enabled, have no access to the Plugins API.